Sweep mode of the policy-monitor skill (privacy-legal plugin, anthropics/claude-for-legal) gives Claude a fixed sequence. Claude first reads the outputs folder path, the policy document and the last sweep date from `~/.claude/plugins/config/claude-for-legal/privacy-legal/CLAUDE.md`. It then scans the outputs folder for files added since that sweep, extracts the approved practices from each one, and diffs them against current policy commitments. Every gap gets a quotation of the current policy, a description of the gap and drafted suggested language. The final step is updating the Last policy sweep date in the same config file.